The gains figure on a trading firm's income statement has to be tied back to its crypto records before the auditors arrive, and the head of accounting wants one document with both an overview and the breakdown.

The tres-report-advisor catalog in the TRES Finance plugin for Claude Code calls the Cost Basis Roll Forward report (`COST_BASIS_ROLL_FORWARD`) the auditor-ready cost basis reconciliation report. It lists four uses for this TRES Finance export: period-end cost basis close, reconciling realized gains to P&L, auditor deliverables (summary plus breakdown), and tracking unrealized gains. The report bridges opening to closing cost basis, which is why it suits a period-end tie-out.

A similarly named report, Asset Roll Forward, is described in the catalog as its quantity-only version. For a question about cost and realized gains, Cost Basis Roll Forward is the one to export.